**Decision Guide: Default or "production-ready" in Deploy on AWS**

Deploy on AWS, a plugin in the Claude plugin marketplace, takes an application to Amazon Web Services (AWS) with architecture recommendations, cost estimates and deployment through Infrastructure as Code (IaC), which defines cloud resources in files. One choice that the user controls through the wording of a request is the kind of configuration the plugin produces.

**Is the application still in development?** No extra instruction is needed. The default is a dev-sized, minimal setup.

**Will it carry a production workload?** Specify "production-ready". That phrase replaces the minimal default with redundant configurations that are multi-AZ, meaning they span multiple Availability Zones.

| Workload | What to specify | Result |
|---|---|---|
| Development | Nothing extra | Minimal, dev-sized configuration |
| Production | "production-ready" | Multi-AZ, redundant configuration |

**Which decisions are left to the plugin?** Its listing says that straightforward ones are settled automatically and that the user is prompted only for genuinely ambiguous choices.

**What happens after the request?** The guided workflow has five stages and runs without the user leaving the editor. Codebase analysis comes first, followed by service recommendations and then monthly cost estimates. The fourth stage generates the Infrastructure as Code in CDK or CloudFormation, and the fifth executes the deployment. In this order, the monthly estimate arrives before the code is generated and before anything is deployed.